A backend developer building an internal release-notes bot wrote his first agent call as if it returned one finished string. Printing the return value gave him no answer text, and he cannot tell where Claude's output is supposed to appear.

In the TypeScript Claude Agent SDK, the basic entry point is the `query()` function, and it returns an async iterable of messages instead of a single value. An async iterable is an object that is read item by item with a `for await` loop. The function takes one object holding a `prompt` and an `options` object for configuration:

```typescript
import { query } from '@anthropic-ai/claude-agent-sdk';

const q = query({
  prompt: 'Your prompt here',
  options: { /* configuration */ }
});

for await (const message of q) {
  // Process messages
}
```

His own handling code belongs inside the loop, where he can inspect each message and pick out Claude's responses, which have the type `assistant`.